**Troubleshooting responses around a user profile delete**

These entries cover `DELETE /v1/user_profiles/{id}` on Claude Platform, which the Python SDK exposes as `client.user_profiles.delete(profile_id)`. A user profile represents one of your end customers.

**The delete returned a server error.** Send it again. A `404` on the second attempt means that the first attempt succeeded and the profile is already gone. For comparison, a normal success repeats the ID, readable as `deleted.id` if you stored the result in `deleted`, with `"type": "user_profile_deleted"`.

**The delete returned a `400` although the attached workspaces are archived.** Check that the request itself goes through a workspace that isn't archived. Then read the error message and follow it, since it can state how long to wait before a retry.

**Inference requests with the deleted ID still work.** This is expected for up to about 10 minutes, even though the user profile endpoints already return a `404` for the ID.

**Inference requests with the deleted ID began failing with a `400`.** The platforms that check the ID on every request reject it after that period. Stop sending the ID, and do so on every platform. For an end customer who leaves, the correct order is to stop sending the ID and then delete.

**An archived workspace still lists the deleted ID.** Its `user_profile_id` field keeps the value after the delete, and you can't clear it.